List Bundle Credentials is an endpoint in the Claude Tag part of Anthropic's beta organization API:

```
GET /v1/organizations/claude_tag/bundles/{bundle_id}/credentials
```

It returns the credentials held by the Bundle named in `{bundle_id}`. They are ordered by `created_at`, with the newest credential first. The response contains no secret for any of the credentials listed.